**Q: Cases are written. How do I run all of them, and what's this trust prompt?**

From your Claude Code plugin's root directory, run:

```bash
claude plugin eval .
```

That executes every case under `evals/`. As each run finishes, a progress line shows the run's score and the verdict of each grader, the pass/fail checks attached to the case. The prompt `Trust this plugin directory?` appears when Claude Code doesn't yet trust the directory, and you accept it by answering `y`. Both `claude plugin eval .` and `claude plugin eval init` can ask it. If you already answered `y` while generating cases with `init`, the run starts right away. If you wrote the cases by hand, the run asks first.